**`confirm` requirement for `type`, `key`, and `hold_key`**

`confirm` is the approval callable of `BetaAbstractComputerToolset20260801`, the beta computer toolset class in the Claude Python and TypeScript SDKs. If your subclass implements `type`, `key`, or `hold_key`, the constructor raises a configuration error unless you pass `confirm` or turn those tools off with `configs`. A class that overrides `execute` counts as implementing all three. In this Python line, `MyDesktop` implements `type` and `key`, `display` wraps the desktop, and `ask_user` is your function that asks a person:

```python
desktop = MyDesktop(display, confirm=lambda context: ask_user(f'Allow the "{context.member}" tool?'))
```